Once a geometry estimate in the claude-for-manufacturing plugin has been confirmed or declined, it has to show who made that ruling and when. Anthropic's contract for the estimate, the plant's internal description of how a part would be made, therefore demands two values as soon as the status leaves `draft`. The name of the estimator who ruled goes in `approval.by`, typed string or null. The time goes in `approval.at`, a timestamp carrying its zone (per rule 4 of the handoff contracts) or null.